`MessageCreateParams` describes a Claude API message request in the Anthropic C# SDK. The minimal non-beta skeleton, using the class from `Anthropic.Models.Messages`, fills in three properties. `Model` takes the plain string `"claude-opus-5-6"`, `MaxTokens` is `1024`, and `Messages` uses collection syntax around one `UserMessageParam` whose `Content` is a string. The finished object is the argument to `client.Messages.Create`, which is awaited.

```csharp
var message = await client.Messages.Create(new MessageCreateParams
{
    Model = "claude-opus-5-6",
    MaxTokens = 1024,
    Messages = [ new UserMessageParam { Content = "Hello, Claude" } ],
});
```